**Trying Claude tool use without a calendar service**

No calendar backend is contacted in the smallest program of the Claude Platform tutorial "Build a tool-using agent". At the spot where production code would make its calendar API call, the Python example substitutes a fixed value, which keeps it self-contained. `claude-opus-5-6` receives that value as the output of `create_calendar_event`, and the expected text reads: "I've scheduled your 30-minute sync with Alice and Bob for Monday, March 30 at 10am." The stand-in behind that confirmation is the dict `{"event_id": "evt_123", "status": "created"}`, stored in the variable `result` in Ring 1.